**Inheriting an MCP tunnel of unknown type**

Someone takes over an existing MCP tunnel in claude.ai and needs to know what kind it is before adding a server in Claude Enterprise. The tunnel's page answers that. Look for two things that may be present, a **Beta** badge and **Beta token**, and one that may be missing, the **Connect tokens** section. Finding either marker, or not finding that section, identifies it as a research preview tunnel.